Owen, a data engineer, fixed an outage in his trace collector yesterday. Today Terraform still shows a `timeout` message for the Anthropic export, and he worries that deliveries are still failing.

The lingering message alone doesn't show that. In Anthropic's Terraform provider, the `anthropic_telemetry_destination` data source reports `last_error` (the most recent failure message) and `last_error_at` (its time) under `delivery_health.traces`. The two always change together, and a later successful delivery doesn't clear them.

Owen should compare times. If `last_success_at`, the time of the most recent successful delivery, is later than `last_error_at`, a delivery has succeeded since that failure.

```hcl
output "trace_health" {
  value = data.anthropic_telemetry_destination.main.delivery_health.traces
}
```

This output shows all three values together for the comparison.